**Decision guide: how CodeRabbit picks a Claude model for each planning task**

CodeRabbit is an AI code review platform that CEO Harjot Gill founded in 2023, built on the Claude Platform and Claude Code. According to Anthropic's article of May 27, 2026, it reviewed 2 million pull requests a week for more than 15,000 customers. Its planning system, which drafts a plan before code is generated, matches each Claude model tier to the complexity of the task in order to optimize cost and latency. The article describes these assignments by tier name.

**Is the task strategic?** Understanding the problem, setting overall direction and driving the orchestration loop go to Opus.

**Does the task turn direction into ordered steps?** Sonnet takes the output from Opus and sequences it into structured planning steps.

**Is the task narrow and specific?** Haiku gets narrowly scoped operations such as context distillation and targeted tool use.

**Is the right tier unclear?** CodeRabbit lets evaluation decide. David Loker, its VP of AI, put the rule this way: "If Haiku does as well as Sonnet on a given task, we use Haiku." Likewise, when the evaluation harness shows that plan quality improves with more room for Opus, Opus gets more room. "We don't guess," he said.

The harness behind those calls had to be built. CodeRabbit already had a mature evaluation system for code review, but nothing that assessed planning output. The team began with hand-tuned examples and manual inspection, then developed a library of LLM judges, each scoring specific dimensions of plan quality.